**Our org has a program from Anthropic, so I assumed all of our API calls are covered. A teammate says that's wrong. Who's right?**

Your teammate is. Anthropic issues a program, such as the Cyber Verification Program, to the organization, but in the Claude Console it applies only to API traffic from workspaces that meet the program's requirements. If one workspace qualifies and another does not, requests from the second workspace fall outside the program even though both belong to the same organization. An organization Admin can check each workspace's status in the Workspaces table on the program's page, reached from Organization settings > Programs.